Not every company could take part, and not every customer qualified, when a new beta opened on Claude Platform on December 17, 2026. A company needed approval first, and it could then extend the offer only to those of its own customers who were eligible. What these companies could offer was Enterprise Frontier Safeguards, known by the abbreviation EFS.